**Teammate says every strict server tool, code execution included, refuses to run unless the call fits its schema. Is he right?**

He has the rule right and the exception wrong. Strict tool use on Claude Platform holds tool inputs to a JSON Schema, but a strict call might still fail to match. When the strict tool is a server tool, it runs only on a call that matches, so a mismatched call doesn't trigger it. Code execution is the exception to that rule. Don't rely on a schema mismatch to keep code execution from running, even though that protection applies to other strict server tools.